A rancher keeps cattle on four separate parcels of dry grassland. In late summer he watches two things at each parcel: how dangerous the fire conditions are and what the wind is doing.

The Fire Risk Index widget in the Tomorrow.io Weather MCP App reports both. It shows wildfire danger, given as the Fire Weather Index, together with wind conditions, across up to 6 locations. His four parcels fall within that limit, so one widget can cover them all inside a Claude conversation. To bring it up he asks in everyday language and names the places. The app's listing in the Claude marketplace offers "Is there wildfire risk near me?" as an example question and says that Claude renders the right widget automatically, using real-time data.